# How to Run marketing-claims-review with the Right Context

These steps cover the marketing-claims-review skill in the product-legal plugin of Anthropic's claude-for-legal repository.

**1. Check your company standards.** The skill reads the `## Marketing claims` heading of `~/.claude/plugins/config/claude-for-legal/product-legal/CLAUDE.md`. It expects three things there:

- the comparative claims policy, which is allowed with substantiation, discouraged or never
- the substantiation standard, meaning what is required before a claim ships
- common rejected claims, so that the review learns from history

**2. Invoke the skill.** Type the command, then supply pasted copy or a file path.

```
/product-legal:marketing-claims-review
[paste landing page copy]
```

**3. Find out whether matter workspaces apply to you.** A matter workspace is a folder that holds one matter's context and outputs. The skill checks `## Matter workspaces` in the practice-level CLAUDE.md. When `Enabled` is `✗`, which is the default for in-house users, the skill uses practice-level context and the matter machinery stays invisible. You can skip steps 4 and 5 in that case.

**4. Choose a matter if asked.** When workspaces are enabled and no matter is active, the skill asks which matter the review is for. Say `practice-level`, or run:

```
/product-legal:matter-workspace switch <slug>
```

**5. Collect the output from the matter folder.** With a matter active, the skill loads that matter's `matter.md` for matter-specific context and overrides. It writes results to `~/.claude/plugins/config/claude-for-legal/product-legal/matters/<matter-slug>/`. The skill is told never to read the files of another matter unless `Cross-matter context` is `on`.

Like every output of the plugin, the review is a draft for an attorney to check and is not a legal conclusion.